Something that looks like a `tools` entry with `cache_control` missing can turn up inside a summary block from the Claude API beta Messages API under compact-2026-09-04. It reproduces a tool's definition as originally sent, and the omission of `cache_control` is expected. Callers return it along with the block and make no changes to it. This value is the `definition` field of a `tool_definition` object in the `compaction` block's `tool_changes`.